**A 400 instead of a fresh answer**

Your code asks Claude to pick up an unfinished turn, and the API is unable to do it. What comes back is an error, never a turn regenerated from the beginning. To learn why, check the 400 `invalid_request_error` response for the value at `error.details.error_code`. Under the Resumable Messages beta, that value names one of four problems:

- `resumption_token_required`
- `resumption_token_unusable`
- `resumption_token_invalid`
- `resumption_request_changed`